**Q: Where do the test cases for a skill go in skill-creator?**

They go in `evals/evals.json`, inside the skill's own directory. In skill-creator, the plugin from Anthropic's `anthropics/claude-plugins-official` repository, this file defines the evals for a skill. It has two top-level fields. `skill_name` must match the name in the skill's frontmatter, and `evals` is an array that holds the individual evals:

```json
{
  "skill_name": "example-skill",
  "evals": [
    {
      "id": 1,
      "prompt": "User's example prompt",
      "expected_output": "Description of expected result",
      "files": ["evals/files/sample1.pdf"],
      "expectations": [
        "The output includes X",
        "The skill used script Y"
      ]
    }
  ]
}
```

For a skill whose frontmatter name is `example-skill`, the file begins as shown, and further evals are added as more objects in the `evals` array.